A contract clause at a roadside-assistance company reads "p90 under 10 s" for the dispatch summaries its Claude API service writes. The developer who inherits it has been averaging response times and tweaking whatever looks slow.

The clause already says what to optimize. It gives a percentile, p90, the time that 90 percent of tasks come in under, and a limit of 10 seconds on the wait for a summary. Passing that goal to `/claude-api latency-optimize` makes it start from the changes that move this number.

First comes a check that the timing data holds enough tasks to show p90 at all; otherwise no result can be judged. Each result is then reported plainly as meeting the target or missing it, with the current setup timed beside the change in the same run. Once one meets it, going further is the developer's call.